**Q: In the Zoom plugin's example for Zoom's built-in transcript, only finalized segments get saved, yes?**

Yes. The AI Integration guide in the Zoom plugin (partner-built folder of Anthropic's knowledge-work-plugins repository) shows a handler for the transcript that Zoom delivers over RTMS, its route for real-time media access. The handler is registered with `rtmsClient.on('transcript', ...)` and takes three fields from each event: `text`, `speaker_id` and `is_final`. It appends the text to the transcript store under that speaker's ID only when `is_final` is true, and does nothing with the other events.

```javascript
rtmsClient.on('transcript', (data) => {
  const { text, speaker_id, is_final } = data;
  if (is_final) {
    transcriptStore.append(speaker_id, text);
  }
});
```